How much accuracy does a large cost cut give up? Across WideSearch, DeepWideSearch, BrowseComp and GDPval, Anthropic measured a drop of only 1 to 3 points for Claude Fable 5 while cost per task fell by somewhere from one third to one half. The change behind that trade was setting the effort level, which developers pick per request on Claude Platform, to `low`. Because many benchmarks are public and might have been seen in training, the trade should be checked on the workload at hand.